On Claude Haiku 5.5, server-side fallback isn't available. Server-side fallback is the Claude API feature that retries a refused request on another model inside the API and adds the second model's events to the stream that is already open. It applies to refusals, which in the Messages API end a stream with `stop_reason` `"refusal"` after a safety classifier stops the response. An app that streams from Claude Haiku 5.5 can't count on the API to perform that retry.